The `--agent` flag of the Claude Code CLI selects the agent used for the main conversation. It takes the name of a custom agent defined in `.claude/agents`, which makes it a way to run Claude Code with a custom system prompt. The name can follow a space or an equals sign. Adding `"agent"` to `settings.json` also sets the default agent for the main conversation.

```
claude --agent <name>
claude --agent=<name>
```